**Activity panel and Show session rail**

**Activity panel** and **Show session rail** are buttons in the title bar of a Claude Code cloud session. Clicking either one brings back the hidden panel beside the chat that holds the **Changes** card, the card that counts lines added and removed. When neither button is visible, open the title bar's **⋯** menu, select **View options** or **More > View options**, and then select **Show session rail**.